**Do `budget_tokens` and `max_tokens` work independently in Claude's extended thinking?**

*On Opus 4.6 I want lots of reasoning and a short reply, so I set `budget_tokens` to 10000 and `max_tokens` to 1000. I assumed they were unrelated limits, but the Claude API returns an error.*

The two values are linked. With extended thinking on older models (Opus 4.6 and earlier), the thinking budget `budget_tokens` has to be smaller than `max_tokens`. Your budget of 10000 exceeds 1000, so the request is rejected. Raising `max_tokens` to 16000 makes it valid:

```
# Wrong: budget_tokens must be < max_tokens
thinking: budget_tokens=10000, max_tokens=1000  -> Error!

# Correct
thinking: budget_tokens=10000, max_tokens=16000
```

The rule is strictly less than, so equal values don't satisfy it either.